Three co-authors on a review article keep their references in different ways. One writes with a BibTeX file, another uses a desktop reference manager, and the third just wants a spreadsheet. The project coordinator needs the same reference list delivered in a form that each of them can import.

Scholar Sidekick, an MCP plugin in the Claude marketplace, exports references in nine formats through its `exportCitation` tool:

1. BibTeX
2. RIS
3. CSL JSON
4. EndNote XML
5. EndNote Refer
6. RefWorks
7. MEDLINE
8. Zotero RDF
9. CSV

EndNote accounts for two of the nine, since both XML and Refer are offered. The tool takes a single identifier or a comma- or newline-separated batch. The coordinator can therefore request the list as BibTeX for the first author, a reference-manager format for the second and CSV for the third.